After an afternoon of back-and-forth, Grace, an office services manager at an architecture firm, finally has Claude reviewing a supplier her way. She dreads explaining it all again next month, so she has started saving her messages in a text file.

Claude Cowork can turn that work into a skill of her own. She tells Claude her rules for the vendor review, such as her deal-breaker controls and her memo format, and then sends:

```
Make what we've done in this task so far into a skill called /vendor-risk.
```

Next she reviews the skill and saves it if Claude hasn't already done so. It takes a few minutes of conversation, and from then on `/vendor-risk` runs with her standards.